FastMCP, the high-level framework in the official MCP Python SDK, supports two main transport mechanisms, according to the Python guide in Anthropic's mcp-builder skill (anthropics/skills repository). The first, stdio, is the default and is meant for local tools; a bare `mcp.run()` starts it. The second, Streamable HTTP, is for remote servers and is selected with a `transport` argument, shown here with port 8000.

```python
# stdio transport (for local tools) - default
if __name__ == "__main__":
    mcp.run()

# Streamable HTTP transport (for remote servers)
if __name__ == "__main__":
    mcp.run(transport="streamable_http", port=8000)
```